Two developers of a graphic novel scripting app disagree. The app runs on Claude Fable 5.2 (`claude-fable-5-2`), and both want another model to step in when a request is refused. One wants the simplest setup; the other insists on choosing the backup model.

The Claude Java SDK supports both through server-side refusal fallbacks, a beta feature set on the beta `MessageCreateParams.builder()` from `com.anthropic.models.beta.messages`. Calling `.fallbacksDefault()` turns it on without naming models. Calling `.fallbacksOfFallbackParams(...)` with a list of `BetaFallbackParam` picks them explicitly.

```java
// option 1
builder.fallbacksDefault();

// option 2
builder.fallbacksOfFallbackParams(List.of(
    BetaFallbackParam.builder().model(Model.CLAUDE_OPUS_4_8).build()));

// needed with either option
builder.addBeta(AnthropicBeta.SERVER_SIDE_FALLBACK_2026_07_01);
```

In this code, `builder` is the beta request builder. The `.addBeta(...)` line adds the required header, `server-side-fallback-2026-07-01`, and the request goes through `client.beta().messages()`.